After installing the Claude Security plugin in Claude Code, Tomás, a freelance web developer on Linux, opens a fresh terminal to scan a client project he has permission to test. His shell answers that it can't find the scanner. He starts hunting through directories, planning to write an alias by hand.

No separate download or alias is needed. The `claude-security` shell command, which runs a vulnerability scan on the current folder, already ships with the plugin. It only has to be put on his `PATH`, the list of folders the shell searches for commands. The plugin has a slash command for that. Tomás opens Claude Code and enters:

```text
/claude-security:install-cli
```

He then follows the instructions it prints. Afterward, `claude-security --help` in his terminal lists the command's options.